**Two phrases that shape a call prep sheet**

"The two or three asks I should make" and "with our response" each do a specific job in a Claude Cowork call prep prompt. The first turns the sheet from a recap into a plan, so the rep walks in knowing what to land before the call ends. The second, attached to the request for likely objections, pairs each pushback with the line the rep will use, drawn from what already worked in the call transcripts.